**Runbook: a new server API key for self-hosted Claude Managed Agents on Docker Compose**

Use this runbook when you upgrade from 0.17.0 or earlier and the server still has the sample API key `<pick-a-strong-server-api-key>`. Run it while no session is active.

**Prepare the terminal**

```bash
unset ANTHROPIC_BASE_URL ANTHROPIC_API_KEY ANTHROPIC_AUTH_TOKEN
```

If these variables stay set, Compose hands them to the server, and the server uses them for model calls. A stack with extra Compose files needs all of its files named in `COMPOSE_FILE`, counting `docker-compose.yml` and any `docker-compose.override.yml`:

```bash
export COMPOSE_FILE=docker-compose.yml:docker-compose.egress.yml
```

A custom project name is exported as `COMPOSE_PROJECT_NAME`.

**Replace the key**

1. Stop your clients and any workers that you run yourself.
2. Read `CMA_SANDBOX_MAX_IDLE` in the running release's `.env` and wait 1 minute beyond it, so sandboxes can save their memory store files. With the default setting, that is 2 minutes in total.
3. Create a key with `openssl rand -hex 32`.
4. Write it as `CMA_SERVER__API_KEY` in the old `.env` and in the new `.env`.
5. Change to the running release's Compose directory, which is the new directory if you have already upgraded.
6. Save the logs, because the restart wipes them and you need them to look for misuse:

   ```bash
   docker compose logs --no-color > incident.log
   ```

7. Restart the server with `docker compose up -d`.
8. Distribute the key to your clients, then bring them and your workers back up.

**Follow up**

Revoke each environment key that you don't recognize, and review your agents and vault credentials for changes, in case the sample key was used by someone else.